A hotel's concierge chatbot attaches extra labels to its Claude requests. Some are set when the client is built, some on individual calls, and some outside the code by whoever deploys it. Different people typed them, with different capitalization habits. The team is moving from the 0.x `anthropic` Python SDK to 1.x.

Header maps need a check during this upgrade. They can be set through `default_headers`, `extra_headers` or `ANTHROPIC_CUSTOM_HEADERS`, and all three names go into the search:

```bash
rg -n -F -e 'default_headers' -e 'extra_headers' -e 'ANTHROPIC_CUSTOM_HEADERS'
```

Two things are worth spotting in each hit. One is duplicate casings, where the same header name appears twice with different capitalization, such as `X-Hotel` and `x-hotel`. The other is any header value given as `bytes`, for example a `b"..."` literal. The search is repeated after editing to confirm that each map was covered.